**Q: I keep seeing "workflow" and "workflow run" around Claude Managed Agents. Is a workflow something I'm supposed to code myself?**

The agent writes it. With dynamic workflows, a Claude Managed Agents agent that faces work with many pieces, such as reviewing hundreds of documents, can write a workflow: a program that runs many agents in phases and combines their results. The server then executes that program in the background, and this execution is called a workflow run.

Dynamic workflows were released on October 9, 2026, in beta, with the `managed-agents-2026-04-01` beta header. Your part is to turn the feature on through the agent's `multiagent` field and to tell the agent in its system prompt when to start a run.